Oliver set up a script that tells Claude Code the team's on-call engineer with every message. Nothing shows in the transcript, so he assumes it is broken.

It is probably working. His script is a `UserPromptSubmit` hook, which runs before Claude processes each prompt, and on exit code 0 it has two ways to add context. It can print plain text to stdout, or, for more control, print JSON with an `additionalContext` field:

```json
{
  "hookSpecificOutput": {
    "hookEventName": "UserPromptSubmit",
    "additionalContext": "On-call engineer this week: Oliver"
  }
}
```

Neither route creates a visible transcript entry. Claude Code injects the plain stdout or the `additionalContext` value as a system reminder that begins with the hook's name, and Claude reads both kinds. To confirm that the text was delivered, Oliver checks the debug log rather than the transcript.